Memory store operations in Claude Managed Agents (public beta) go beyond creation to five more: `retrieve`, `update`, `list`, `delete` and `archive`. They act on the store, the workspace-scoped collection of text documents that persists across sessions. The `list` operation takes filters: `include_archived`, plus the pair `created_at_gte` and `created_at_lte` for creation time. `archive` deserves care, since an archived store cannot be unarchived.